# True or false: five statements about Claude prompt caching

Each statement concerns the Claude Messages API, where a block carrying `cache_control` is called a breakpoint. The lookback is the backward search, at most 20 positions long, for an existing cache entry.

**1. A breakpoint on block 8 also creates entries at blocks 1 through 7.**
False. Exactly one entry is written, for the prefix that ends at block 8.

**2. A read can succeed at a block that is unmarked in the current request.**
True. A match can occur at the breakpoint or at an earlier position inside the window, provided a prior request wrote an entry at that spot.

**3. System instructions come first in the cached prefix.**
False. The sequence is `tools`, `system`, `messages`. It is a hierarchy: `system` builds on `tools`, and `messages` builds on the two before it.

**4. A timestamp in the marked block is harmless when a long static prompt precedes it.**
False. The timestamp is hashed with the rest of the prefix, so the hash is new each time. If the static blocks never had their own breakpoint, the lookback comes up empty. The application pays for a cache write on every call and gets no cache read.

**5. Thirty parallel tool calls in one turn use up the lookback window.**
False on the Claude API. An unbroken run of `tool_use` blocks is counted as a single position, and an unbroken run of `tool_result` blocks is counted the same way. Such a turn does not, on its own, move the previous request's entry out of reach.